**Claude Tag sessions in the Compliance API**

The Compliance API gained coverage of Claude Tag sessions started in Slack with the Claude Code 2.1.323 release on November 12, 2026. The addition allowed two things: listing the sessions and reading their transcripts. It was released in beta and applied to Enterprise plans.